**Q: So I've added the Turf plugin to Claude Code and honestly I don't know where to begin. Is there some kind of tutorial built in?**

There is. The Turf plugin, which lets you plan, apply and destroy Terraform-compatible configurations with the OpenTofu-based tool Turf, includes a command for learning it:

```
/turf:guide
```

It gives you a hands-on walkthrough of Turf on real examples, taking one use case at a time. The walkthrough runs only when you type `/turf:guide`, so you start it when you want it. It is one of the plugin's three commands. The other two are `/turf:up`, which deploys or updates infrastructure in a configuration directory, and `/turf:destroy`, which tears down all the infrastructure that such a directory manages.